# Briefing: growing the anthropics/healthcare fraud-detection skill in detectors and in claims

The fraud-detection skill in Anthropic's anthropics/healthcare repository can grow in the number of detectors it runs and in the number of claims it screens. Its `scripts/CLAUDE.md` file covers both, and the detector file is central to each.

**More detectors.** A detector is a file at `scripts/dNN-<slug>.js`. It exports `detector = {id, tier, scheme, label, cat, needsJudgment, link?, run(claims, ctx)}`, where the question mark shows that `link` may be left out. Wiring is mostly automatic. `registry.js` auto-discovers the file, and four values derive without editing: SCHEME, LINKS, NEEDS_JUDGMENT and COVERED_SCHEMES. The sandboxed workflows get the detector roster from the `referrals.index.json` meta, which `screen.js` writes. A developer still edits the `ARCHITECTURE.html` grid and adds a `REFERENCE-DATA.md` table row by hand. The ROW_SPECS in `source-row.js` need an edit as well if the detector has a citable reference-table row.

**More claims.** A small corpus runs in memory, as `loadCorpus → detectors iterate array`. At 250K+ claims, the documented scale path has detectors run as DuckDB joins. The claims stay in-table, and every `dNN-*.js` file issues:

```
CREATE TABLE findings_dNN AS SELECT … FROM claims JOIN <ref>
```

The later stages change too. The adjudicate and synthesize agents stop receiving the full sweep and query on demand per NPI, the provider identifier. According to `scripts/CLAUDE.md`, the reference tables for those joins are already in place.